`Multi_Modal.ipynb` is the last of the six notebooks listed in the `third_party/LlamaIndex` folder of the Claude Cookbooks, the `anthropics/claude-cookbooks` repository on GitHub. It helps developers build multi-modal applications using LlamaIndex, which is a data framework for LLM-based applications that benefit from context augmentation. The folder as a whole provides cookbooks for building LLM applications using Anthropic and LlamaIndex.